Live token, cost, and host metadata arriving event by event at your own collector is what OpenTelemetry logging for Cowork and monitoring for Claude Code provide. Fetching a retained transcript of a session from Anthropic when you ask for it is a different job. That job belongs to the Compliance API, which accepts the Compliance Access Key you already have.